Every lunchtime Kwame, an account executive, opens his calendar, lists his afternoon calls, and types a reminder for each one. He would hand this chore to Claude in Slack, but it concerns only him and depends on his own calendar, so the sales channel seems like the wrong place.

A one-to-one DM with Claude is the right place. In Claude Tag, which is Claude working in a Slack workspace, that kind of DM runs on the user's own claude.ai account with the user's own connectors, rather than on the organization's account. That arrangement suits personal tasks. Kwame opens a DM with Claude and writes:

```text
Pull my afternoon meetings from my calendar and draft a one-line prep note for each.
```

He needs no `@Claude` mention, since every message in a one-to-one DM reaches Claude.